**What stays the same across platforms when retrieving a session**

Moving a Managed Agents session lookup between the Claude API, Claude Platform on AWS and Google Cloud (Anthropic managed) changes the URL and the credentials in the example requests, but two header values carry over unchanged. The version is `2026-10-21`, sent as `anthropic-version`, and the beta is `managed-agents-2026-04-01`, sent as `anthropic-beta`. Every one of the three examples for the beta Get Session endpoint includes that pair.